The `user_profile_id` field of an archived Claude Platform workspace keeps its value after the attached user profile, the record for one end customer, is deleted. Each archived workspace that had the profile attached goes on showing the deleted ID, and you can't clear it. The user profile endpoints, meanwhile, return a `404` for that ID.